**I've operated plenty of internal dashboards, and visibility rules are always the first thing I pin down. Where is that spelled out for the console on a self-hosted Claude Managed Agents server?**

Look at "Use the console on your server" (https://platform.claude.com/docs/en/managed-agents/self-hosted/console). It describes who sees what in the console, and it also covers setting up sign-in, so both topics are in one place.

A related question has a separate home. Who can reach the server at all, and what leaves your network, are described in "Data and access in self-hosted Claude Managed Agents". Go to the console guide for what a person sees in the console, and to the data and access guide for reachability and outbound data.